**`option.WithFederationTokenProvider()`, `IdentityTokenConfig` and their equivalents**

`option.WithFederationTokenProvider()` in the Go SDK and `IdentityTokenConfig` in the Java SDK are how those Anthropic SDKs receive the identity token for Workload Identity Federation, such as the Microsoft Entra token of an Azure Kubernetes Service pod. The remaining Anthropic SDKs spell the same option differently. Rust has `.identity_token()`, C# has `IdentityTokenProvider`, PHP has `identityProvider`, TypeScript has `identityTokenProvider`, and Python has `identity_token_provider`. Supplying it lets the SDK exchange the identity token for an Anthropic access token and keep that token refreshed.